Netlify Enterprise appears on the Claude Marketplace in the category of deployment platform, with the label "Powered by Claude". Its listing describes Netlify as "a unified, secure platform to build and deploy apps". The arrangement it presents has two parts: a team builds its apps with Claude, and those apps are then brought to life on Netlify.